Engineers attached to the craft of the code they write can go through something like an identity crisis, with anxiety or stress, as AI changes their work. A leader grasps this best by playing with the tools personally, which reveals both their power and how drastically workflows must shift, and also helps in encouraging a team to adopt them. DoorDash CTO Andy Fang offered that counsel to fellow engineering leaders when Boris Cherny asked for his advice in their Office Hours interview.